**Annotated script: one Cloud KMS key for all three EFS regions**

This script belongs to a platform offering Enterprise Frontier Safeguards (EFS, in beta; Preview on Google Cloud) that uses the `us`, `eu` and `global` regions and wants a single optional encryption key for them.

```bash
gcloud kms keyrings create KEY_RING \
  --project=KEY_PROJECT_ID --location=LOCATION

gcloud kms keys create KEY \
  --project=KEY_PROJECT_ID --keyring=KEY_RING --location=LOCATION \
  --purpose=encryption --protection-level=hsm

for r in ar-us ar-eu ar-global; do
  for role in roles/cloudkms.cryptoKeyEncrypterDecrypter roles/cloudkms.viewer; do
    gcloud kms keys add-iam-policy-binding KEY \
      --project=KEY_PROJECT_ID --keyring=KEY_RING --location=LOCATION \
      --member=serviceAccount:cmek-service@pinnacle-antfort-$r.iam.gserviceaccount.com \
      --role=$role
  done
done
```

*Creation.* The key ring comes first, then an HSM-protected key whose purpose is encryption. `LOCATION` is chosen to fit your data residency rules.

*Grants.* The EFS key service has a separate address per region, and each region that the key serves needs both roles. Three regions produce six bindings. Drop from the loop any region the key won't serve.

*Registration.* With the grants in place, register the key through the Admin API, signed in with admin access. In the Python SDK:

```python
import anthropic

client = anthropic.Anthropic()

external_key = client.organization.external_keys.create(
    display_name="efs-google-cloud-us",
    provider_config={
        "type": "gcp",
        "key_name": "projects/KEY_PROJECT_ID/locations/LOCATION/keyRings/KEY_RING/cryptoKeys/KEY",
    },
)

print(external_key.id)
```

Save the printed ID, which begins with `ekey_`.

*Reach.* Disabling the key cuts off access to the records, which are the encrypted copies of prompts and responses, and it stops end customers' requests as well. Safety Cases and the readable text copies of flagged prompts and responses are outside the key's protection and rely on the bucket's own encryption.